Relocate the calls and delete the keys: those two tasks remain once other organizations' API keys are gone from a `limited` cloud sandbox. They apply to keys that your session's organization or its trusted organizations own. A call whose result the agent needs during the session can become a narrow custom tool that your application runs and whose input it checks, while many other calls can run from your own machine, CI, or servers. The keys themselves go even when a vault holds them. In Claude Managed Agents (beta), this pair of tasks is the separate job of removing the session organization's keys.